`docker compose ps cma-server` is the status check to run after you recreate the `cma-server` service of self-hosted Claude Managed Agents on Docker Compose, such as at the end of email setup. The expected status is `healthy`. For any other result, read the logs of `migrate` and `cma-server`:

```bash
docker compose ps cma-server
docker compose logs migrate cma-server
```